On every conversation, the runtime behind Anthropic's Slack analytics agent re-reads the `skills/` directory that it mounts from the data team's repo. The contents are markdown instruction files on disk, called skills, and the agent handles them like any other project file. This arrangement keeps the instructions continuously refreshed instead of shipped once and forgotten. According to Anthropic's data team in August 2026, treating skill files as served content in this way was the single most important architectural decision in its Claude Tag deployment.